A relocation assistant is helping three colleagues prepare paperwork. One needs a photo for Canadian documents, another for Japanese ones, and the third for Italian ones. Before she settles on a tool, she wants to know whether a single one covers all three countries.

Passport & ID Photo, a plugin in the Claude marketplace that builds passport or ID photos from pictures in a MegaScenes library, lists seven formats:

- US
- EU/UK/Italy
- Canada
- India
- China
- Japan
- Australia

Her three cases are all on that list. Canada and Japan each have their own format, and Italy falls under the combined EU/UK/Italy entry. Whichever format applies, the plugin crops and sizes the photo to it at 300 dpi (dots per inch). A country outside these seven entries is not named in the plugin's listing.